Five approvers named in a contract review and one escalation draft on file means four escalations are still unrouted. The general formula is N − M, where N counts the approvers named by the review and M counts the existing `escalation-flagger` drafts, each of which names one approver. This subtraction is the third step, labelled "Reconcile," in the escalation check that Anthropic's commercial-legal plugin builds into its `stakeholder-summary` skill in the claude-for-legal repository.